Pooled budget priority is a Claude Enterprise setting for pooled group budgets, the shared monthly amounts that are in beta. It decides one thing only: the order in which pooled budgets pay for a user who is in several groups. It doesn't determine which group's member monthly limit applies to that user. A separate setting, Member limit from groups under Spending defaults, makes that choice.